Lance Braunstein, CTO of the trading firm Optiver, explained why consistency set Claude apart for the firm: "Plenty of models can do any individual step in this pipeline. Far fewer will do fifteen steps in sequence and still be right at the end, and that's what long-horizon engineering work demands." Optiver also values output that flags uncertainty over a plausible guess, because in exchange connectivity a mistake that slips through review reaches the market. The firm's connectivity work used Claude Code with Claude Opus 4.6, Opus 4.7, Fable 5, Fable 5.1 and Opus 5.5.